A professional services firm that wants Claude to draw on the relationships held across the whole firm is the intended user of one plugin in the Claude marketplace. That plugin's listing says it gives Claude access to the firm's collective relationship network, and that the access is in real time. The product making this claim is the Introhive MCP Server, which Introhive describes as purpose-built for firms of this kind.